A backend developer at a software help desk assumed that support staff would open each shared session and invite the customer in. She wrote an endpoint for that. In testing, however, the customer's side seems to start the share and produce the code on its own, and she cannot tell which side is in charge.

The cobrowse-sdk troubleshooting guide in the Zoom plugin, a partner-built Claude plugin, covers this under the heading Confusing "Who Creates the Session?". Its symptom matches hers: an "agent creates session" endpoint exists, while the customer flow appears to start the share and generate the PIN.

In a Zoom CoBrowse SDK integration, the guide says to treat the customer's start/share as the action that creates the shareable context, meaning the PIN and session. The agent then joins using that PIN/session info. She reorders her flow so that the customer starts and the agent joins second.